Which film clips improved, and which slipped? A developer refining a Claude-powered subtitle translator sees the overall eval score climbing but suspects that a few idiom-heavy scenes are getting worse. She has started a script to join every round's results into one grid.

The eval hill-climbing layout, which stores the history of a run, change and rerun loop, already includes that grid:

```
.claude/hillclimb/<flow>/
  trajectory/
    scores.tsv
```

`trajectory/scores.tsv` holds the per-case mean of the primary metric, with one column per round, so she can follow a single scene across all rounds. It is a derived file. The report builder produces it, in either its full or lite form, so she doesn't write or maintain it by hand. It covers only the primary metric. Other grades remain in each round's `results.jsonl`, which has one JSON object per case and rep.